Before adding AI to Zoom meetings, a developer needs a route to the meeting's media, a service to analyze it and infrastructure that can process it in real time. The media route can be RTMS access (real-time media) or the Linux Meeting SDK; only one of the two is required. The AI/ML service can be OpenAI, Azure or a custom one. These three items form the prerequisites list of the AI Integration guide in the partner-built Zoom plugin in anthropics/knowledge-work-plugins.